# A conversation about delivering a draft mid-run with Claude Fable 5

**Priya:** Our agent drafts an announcement early, then keeps working asynchronously for a long time. How does the user see the draft without the turn ending?

**Tomas:** Define a tool whose input is the message itself. Tool inputs are never summarized, so the draft arrives exactly as Claude Fable 5 wrote it.

```json
{
  "name": "send_to_user",
  "description": "Display a message directly to the user. Use this for progress updates, partial results, or content the user must see exactly as written before the task finishes.",
  "input_schema": {
    "type": "object",
    "properties": {
      "message": {
        "type": "string",
        "description": "The content to display to the user."
      }
    },
    "required": ["message"]
  }
}
```

**Priya:** What does our application do on a call?

**Tomas:** It renders the input straight into the UI and returns a simple acknowledgement as the tool result. Also instruct the model in the system prompt to use the tool, since Claude Fable 5 rarely calls it otherwise.

**Priya:** Should every status line go through it?

**Tomas:** No. Drafts, code snippets, updates with specific numbers and answers to mid-loop questions belong there. Routine progress is typically covered by the model's own summaries, and routing narration or reasoning through the tool defeats its purpose.

**Priya:** One more complaint: after many tool calls, the closing message is hard to read.

**Tomas:** That is a separate issue. In extended or agentic conversations, Claude Fable 5 can slip into arrow-chain shorthand, deep implementation detail, overly technical phrasing, or references to thinking the user never saw. A communication-style addendum mitigates it: terse shorthand is allowed between tool calls, while the final summary is written for someone who saw none of that.